**Worked example: from portfolio numbers to planning topics in the Miller demo**

The Miller demo is the sample `/pre-meeting` prep document in Anthropic's Claude for Financial Advisors plugin. All of its names, figures and dates are illustrative, and the document says none of it was pulled from a connected tool or should ever be written to one.

*Performance.* The Portfolio Review reports quarter-to-date (QTD) and year-to-date (YTD) returns net of fees, as the platform reports them. The portfolio shows +3.8% QTD and +9.2% YTD, against +4.1% and +9.6% for the blended 60/35/5 benchmark.

*Drift.* A target-versus-actual table puts equities at 65% against a 60% target, fixed income at 30% against 35%, and cash at its 5% target. A line on cash and flows and a current-positioning summary follow.

*Analytics.* On a real client, three reads come from the portfolio analytics and risk platform and are folded in on the document's first pass. In the sample, volatility and risk drivers show 11.2% annualised. The stress test, labelled a hypothetical 2022-style rate shock on current holdings and not a forecast, costs an estimated 14.8%, about $355K. Allocation versus the closest model finds Moderate Growth 65/35 the nearest match.

*Planning.* Planning Opportunities turns the 5-point equity drift into a topic for discussion: whether to rebalance. It also lists a partial Roth conversion as worth modeling, 529 funding, and an age-59½ milestone to flag with no action. A plan snapshot from the planning platform ends it: plan last updated 2026-05-14, net worth $3.2M, probability of success 81%, and a retirement goal of $150,000 a year starting 2030.